**Troubleshooting: an enum lookup fails on a structured output from Claude Haiku 5.5**

*Symptom.* An application uses structured outputs, the Claude API feature that constrains a response or a tool input to a JSON schema. A request to Claude Haiku 5.5 completes normally, yet the application can't find the returned string among its allowed values. The schema is:

```json
{
  "type": "string",
  "enum": ["Conversation Topic 1", "Conversation Topic 2", "Conversation topic 3"]
}
```

The output holds `"Conversation Topic 3"`, with a capital T, which isn't in the list.

*Cause.* Claude Mythos Preview and models numbered 5.5 or lower don't guarantee the capitalization of string `enum` and `const` values. The mismatch typically shows up in the opening letter of a word after a space. It can occur in JSON outputs and in strict tool use (tools with `strict: true`).

*Why nothing was flagged.* The API raises no error for this case and sets no special `stop_reason`. A handler that waits for `schema_enforcement_failed` never runs, because Claude 5.5 and earlier models don't return that stop reason at all.

*Fix.* Match enum values without regard to case. This Python function maps the returned string back to the spelling in the schema:

```python
ALLOWED = ["Conversation Topic 1", "Conversation Topic 2", "Conversation topic 3"]
BY_LOWER = {value.lower(): value for value in ALLOWED}

def canonical(returned):
    return BY_LOWER[returned.lower()]

canonical("Conversation Topic 3")  # "Conversation topic 3"
```

*Prevention.* Keep enum members distinct in more than their capitalization. If a schema listed both `"High Priority"` and `"High priority"`, a change of case could turn one into the other, and a case-insensitive match couldn't tell them apart.